A startup founder notices that each of her employees runs an AI agent privately on their own laptop, and nobody else can see or build on the results. She is looking for a company whose stated aim is to put humans and agents in one shared space. In Anthropic's customer story on Notion, Product Manager Eric Liu set out that goal directly: "We want to be the place where people and agents meet to do work." Notion pursues it by building agent orchestration on Claude Managed Agents, Anthropic's suite of APIs for building and deploying cloud-hosted agents. Teams delegate work from a shared task board, can start 30+ concurrent agent tasks from a single board, and have results routed to the right people for review. Liu's sentence describes what Notion wants to become.